Where a Zoom meeting appears in a web app depends on the view chosen in the Zoom Meeting SDK for Web. A full-page meeting UI placed in an automatic `#zmmtg-root` container is what Client View produces. A meeting UI embedded in a custom element that the developer provides, which suits custom layouts and React, Vue or Angular apps, is what Component View produces.